**Q: How would the Claude Code automation recommender tell that my team uses Slack, and what would it want Slack for?**

Slack webhook URLs in the codebase are the signal. The claude-automation-recommender skill, part of the claude-code-setup plugin, has a table of detection patterns in its `mcp-servers.md` reference, and that table maps Slack webhook URLs to Slack MCP. An MCP (Model Context Protocol) server connects Claude to an external service, and Slack MCP is listed as best for Slack workspace integration. The reference gives three occasions for recommending it: a team that uses Slack and wants to send notifications, deployment notifications that go to alert channels, and incident response, where the example is posting updates.